`max_tokens`, session budgets, and workspace spend limits each act at their own level on Claude Platform. `max_tokens` sets how long one response may be. A session budget sets how much one Claude Managed Agents session may spend. The two do different jobs, so each is set where it applies. Behind both of them, a workspace spend limit is the final backstop.